**Q: My understanding is that math-olympiad normally keeps its agents away from computation and permits it only in one special mode. Correct?**

That's correct. Under the tool policy of the math-olympiad skill in Anthropic's anthropics/claude-plugins-official repository, solvers and verifiers use thinking only in the tight-budget workflow. The skill's reason is short: "Competition math is reasoning." Computation is reserved for what the skill calls deep mode.

Even in deep mode computation is bounded. The skill's example is a recurrence that grows doubly-exponentially, which can't be computed past about n~30. For such a recurrence it says to work mod 2^m instead.